**Where does Claude Code save my Vertex AI wizard settings? I looked in `~/.claude/settings.json` and found nothing.**

Check whether the `CLAUDE_CONFIG_DIR` environment variable is set. The wizard for Google Cloud's Agent Platform (formerly Vertex AI) writes to `~/.claude/settings.json`, except when `CLAUDE_CONFIG_DIR` is set. In that case it writes to `$CLAUDE_CONFIG_DIR/settings.json`.

In either location, this is your Claude Code user settings file, and the wizard's values go in its `env` block. If you want to alter them, running `/setup-vertex` after sign-in reopens the wizard so you can change your credentials, project, region, or model pins.